**Q: API is an initialism, so a new public type in the Anthropic SDK for Rust should be spelled `APIKey`, all capitals, right?**

No. REVIEW.md in the anthropic-sdk-rust repository says that in PascalCase and camelCase an initialism is written like a word: `ApiKey`, `AwsClient`, `UserId`. A product name that isn't an initialism keeps its capitals, as in `GitLab`. A new hand-written public name, parameter or option with a word in the wrong case is reported as Important, the file's label for findings raised alongside functional bugs.

Two exemptions exist. The rule does not apply to a name that overrides or implements an existing one, or to an option that is the same option on another client.